Telling content block deltas apart in the Claude Messages API comes down to the `type` field, which also indicates where the payload sits. A value of `"citations_delta"` means the content is in `citation` and the object is a `CitationsDelta`. With `"text_delta"`, the string is in `text`, which makes it a `TextDelta`. For `"input_json_delta"`, the string is in `partial_json`, as in the example below, and the object is an `InputJSONDelta`.

```json
{"type": "input_json_delta", "partial_json": "{\"a\": "}
```